URLs that the web fetch tool of a Managed Agents agent on Amazon Bedrock may fetch can come from custom tools' results, from `web_search` and `web_fetch` results, or from the text of user messages. All of these origins are allowed when nothing is specified. Choosing among them is the job of `url_sources`, found in the `web_fetch` config of the `anthropic_beta_bedrock_agent` resource of the Anthropic Terraform provider. This example leaves it out, so no origin is excluded.

```terraform
tools = [{
  agent_toolset_20260401 = {
    configs = [{ web_fetch = { permission_policy = { always_ask = {} } } }]
  }
}]
```